A venture analyst is mapping the companies that help banks check new clients before opening accounts, and she wants to know who does this with AI and whether large firms actually buy it. One name on her list is Parcha.

Parcha helps banks and fintechs onboard customers efficiently with stronger compliance. Its product uses AI to scale customer due diligence, the process by which a financial institution examines the businesses and individuals it takes on. Anthropic's customer case study on Parcha answers her second question with names: Parcha serves some of the world's largest fintech companies, including Airwallex, Pipe, Flutterwave and Alloy. According to the case study, Parcha helps them navigate complex regulatory requirements while maintaining rapid growth. The analyst records Parcha as a vendor to both banks and fintechs, with those four companies as named customers.